Someone looking for help with a paid Claude plan such as Pro, Max, or Ultra does not need to search three separate areas of the Claude Help Center. These three plans are filed together as paid plans in a single collection of articles, and its title lists them in order: "Pro, Max, and Ultra plans".